**Hiding fields first, revealing them only when necessary**

To limit what a support agent sees while viewing a customer's browser through Zoom Cobrowse, the recommended starting point is hidden fields, with unmasking done only where it is needed. In practice this means adding the `.pii-mask` class generously across the page, since fields with that class are masked. A settings example points the masking selector at it:

```javascript
piiMask: {
  maskType: "custom_input",
  maskCssSelectors: ".pii-mask"
}
```

The Zoom plugin's co-browsing guide makes this recommendation and calls the practice "Selective Masking".